Traceability of every number to the ledger is the claim attached to the board-ready reporting offered by Rillet, an agentic ERP powered by Claude. A user can have agents prepare the financial statements, look into variances and give an explanation of what changed and the reasons for it. This description comes from Rillet's page on Claude Marketplace.